**What are those `---` lines at the top of every `SKILL.md` I've seen? Do I need them?**

Yes. They enclose the YAML frontmatter, the first of the two parts of an Agent Skill's `SKILL.md` file. The frontmatter holds two required metadata fields, `name` and `description`. Everything after the closing `---` is the second part, a Markdown body with the instructions for Claude, such as an overview and a quick-start code sample. A basic Skill can consist of this one file and nothing else:

````markdown
---
name: pdf-processing
description: Extracts text and tables from PDF files, fills forms, and merges documents. Use when working with PDF files or when the user mentions PDFs, forms, or document extraction.
---

## Overview
This guide covers essential PDF processing operations using Python libraries.

## Quick Start
```python
from pypdf import PdfReader

reader = PdfReader("document.pdf")
print(f"Pages: {len(reader.pages)}")
```
````